Trust from the correct tunnel is missing if its page in claude.ai doesn't list the certificate authority (CA) of an install that brought its own CA or server certificate. While correcting a wrong MCP tunnel domain or ID in Claude Enterprise, have an Owner or Primary Owner look for it, ask them to add the CA if it is absent, and then deploy the correct value. Never add one that appears as revoked. For research preview tunnels, release 3.0.0 is the minimum.